Every Claude call in a community-forum moderation bot is meant to be non-blocking, so the Java code repeats `client.async()` in dozens of places. One contributor forgot it once, and that call waited for its reply.

The Anthropic Java SDK can build a client that is asynchronous from the start. The type is `AnthropicClientAsync`, and `AnthropicOkHttpClientAsync` creates it:

```java
AnthropicClientAsync client = AnthropicOkHttpClientAsync.fromEnv();

MessageCreateParams params = MessageCreateParams.builder()
    .maxTokens(1024L)
    .addUserMessage("Summarize the reports about this post")
    .model(Model.CLAUDE_OPUS_5_6)
    .build();

CompletableFuture<Message> message = client.messages().create(params);
```

No `async()` step is needed, because `client.messages().create(params)` already returns a `CompletableFuture<Message>`, a placeholder that completes when the reply arrives. The bot loses no settings by switching. The asynchronous client supports the same options as the synchronous one, and the difference is that most of its methods return `CompletableFuture`s.